A database administrator named Helen has a check that runs every minute. While a replica is lagging, the check reports the same problem again and again, and she wants all those reports treated as one incident.

The field for this is `dedup_key` in the body of a PagerDuty Events API v2 `/v2/enqueue` request. The endpoint reference in the claude-tag-plugins pagerduty-api skill describes it as unique per incident, and events sent with the same key are grouped together:

```json
"dedup_key": "<unique per incident — events with the same key group>"
```

Helen picks one key for the lagging-replica incident and sends it with every report about that problem, so the events group. A different incident gets a different key. The same field is also required, with `routing_key` and `event_action`, when she later sends an `acknowledge` or `resolve` event.